An illustrator with a stack of prints wonders whether she must hire a developer before she can sell them online. Anthropic's case study on Hostinger describes someone in a similar spot. A freelance graphic designer, frustrated by restrictive e-commerce platforms, used Hostinger Horizons, Hostinger's AI website builder, to describe a clean, minimalist portfolio site with a shop for art prints, categories for different sizes and a checkout. Within minutes, Claude helped Horizons generate a fully functional e-commerce site with a product gallery, an integrated payment gateway and appealing design. Dainius Kavoliunas, Head of Product for Hostinger Horizons, said: "This user was able to launch their business in a single afternoon, saving what would have been thousands of dollars and weeks of work with a traditional developer."